An engineer choosing among Amazon Bedrock, Amazon Bedrock (bedrock-runtime) and Claude Platform on AWS may ask whether schema-matching JSON from Claude is stable on each. It is, on all three. The same holds on the Claude API, on Microsoft Foundry, and on Claude Models on Google Cloud in both its Anthropic managed and Google managed forms. The stable feature in question, which makes Claude's reply follow a JSON schema supplied in the request, is structured outputs.